**I work with scanned forms and app screenshots, never charts. I assume the Claude Cookbook zoom tool is a chart thing and won't help me?**

It fits your images too. The zoom tool in the Claude Cookbook notebook "Giving Claude a zoom tool for reading fine image detail" lets Claude request a region of an image and get back a magnified crop taken from the full-resolution original. Charts are only the notebook's running example. The same pattern applies anywhere detail is small relative to the image: dense documents, diagrams, UI screenshots, schematics, scanned forms and photos of labels. Keep in mind that the published accuracy figures for `claude-fable-5` and `claude-sonnet-5` were measured on Chartography, a chart-reading benchmark, and that each zoom call costs extra tokens.